**Q: My understanding is that a Sales/BD tear sheet from the S&P Global plugin doesn't draw on the segment, valuation or peer comparison files. Correct?**

Correct. The tear-sheet skill in anthropics/financial-services saves S&P Capital IQ data to intermediate files in `/tmp/tear-sheet/`, and it assigns those three files to Equity Research, IB/M&A and Corp Dev tear sheets only. Sales/BD is not listed as a user of any of them. Each is a CSV with fixed columns:

- `segments.csv` has `period,segment_name,revenue,source`.
- `valuation.csv` has `metric,trailing,forward,source`.
- `peer-comps.csv` has `ticker,metric,value,source`.

Because the skill says files irrelevant to the current audience need not be created, a Sales/BD run can finish without these three in the working directory.